**One category scores low, and I think I know why**

*The eval summary for my Claude-powered app shows refund questions doing worst. My guess is the prompt is too vague there. Should I just rewrite it?*

Open the transcripts of those failing cases before you edit anything. In eval hill-climbing (`/claude-api hillclimb`), the loop that runs a fixed eval, reads failures, changes the codebase and re-runs, failures are diagnosed from the actual transcripts. Guessing a cause from a low category score is pattern-matching on summary statistics, which is the shortcut to avoid. The summary told you refund questions are weak, and the transcripts show what happened in each failing case. Choose your change from what you read there.